**`http://127.0.0.1:8080/bootstrap`**

`http://127.0.0.1:8080/bootstrap` is the address at which the Claude in Office Python bootstrap reference server, from Anthropic's anthropics/financial-services repository, is tested when it runs locally. The test is a curl request with two headers. `Authorization: Bearer $TOKEN` carries the token, which in local runs is a fake one stored in the `TOKEN` shell variable. `X-Claude-User-Agent` identifies the Office host, with a value such as `claude-word/1.0.0`.

```bash
curl -H "Authorization: Bearer $TOKEN" \
     -H "X-Claude-User-Agent: claude-word/1.0.0" \
     http://127.0.0.1:8080/bootstrap
```